For a script that must be able to perform every management request on organization webhook endpoints (beta on the Claude API; URLs where Anthropic sends organization events), use an Admin API key. A personal key or service account key also qualifies as a credential when it is scoped to the organization, as does an `org:admin` access token. Avoid an `org:admin` token tied to a non-default workspace, since none of these requests work with it.